Two different keys exist in a self-hosted Claude Managed Agents setup on Docker Compose. The server calls models with a Claude API key, and clients such as the `ant` CLI authenticate to the server with a server API key. For `ant`, the second one is correct, even though the shell variable is called `ANTHROPIC_API_KEY`. From the `compose` directory, in a terminal separate from the one used for `docker compose`, export:

```bash
export ANTHROPIC_BASE_URL=http://127.0.0.1:8400
export ANTHROPIC_API_KEY=$(grep '^CMA_SERVER__API_KEY=' .env | cut -d= -f2)
```

The first line selects the server on port 8400. The second extracts the value that `.env` stores under `CMA_SERVER__API_KEY`.